**Design note: a mock server for beta Managed Agents calls made by the Anthropic TypeScript SDK**

We are writing a test mock that matches each SDK call by HTTP verb and path, then answers with the right response type. Deriving routes and types from method names fails in four places, so these are registered by hand.

**Sending session events.** A route ending in `/send` would be wrong. `client.beta.sessions.events.send(sessionID, { ...params })` is a plain POST to the collection, /v1/sessions/{session_id}/events. The mock answers with `BetaManagedAgentsSendSessionEvents`.

**The two stream routes.** Sessions and their threads (objects nested under a session, each with its own events) do not place the stream in the same spot:

```
GET /v1/sessions/{session_id}/events/stream
GET /v1/sessions/{session_id}/threads/{thread_id}/stream
```

The thread route omits `/events`, so one shared template for both would be incorrect.

**Running a deployment.** `client.beta.deployments.run(deploymentID, { ...params })` maps to POST /v1/deployments/{deployment_id}/run. The path is predictable, but the body type is the exception: the mock must return a `BetaManagedAgentsDeploymentRun`, which represents the run, instead of a `BetaManagedAgentsDeployment`.

**Validating an MCP OAuth credential.** A vault holds credentials, and `client.beta.vaults.credentials.mcpOAuthValidate(credentialID, { ...params })` validates one that is used for MCP (Model Context Protocol) OAuth. The method is camelCase and the path segment is snake_case: POST /v1/vaults/{vault_id}/credentials/{credential_id}/mcp_oauth_validate. We spell that segment out literally as `mcp_oauth_validate`. The response type is `BetaManagedAgentsCredentialValidation`.

Tests for these routes assert the first argument too: `sessionID` for `send`, `deploymentID` for `run` and `credentialID` for `mcpOAuthValidate`.